Consider a server certificate that you issued for an MCP tunnel in Claude Enterprise: it is signed with SHA-256, holds an ECDSA key on P-521, and expired yesterday. Its signature is strong enough, since SHA-256 is the minimum. Its key is fine, as P-256, P-384, or an RSA key of at least 2,048 bits would be. The certificate still falls short, and the rule it breaks is the Validity requirement, which asks that it be within its validity period.